Each Monday, Inês briefs her firm's allocation team on one large economy, and the country changes with the news. She wants a single view she can turn from one economy to another without rebuilding it.

The LSEG plugin for Claude offers the Macro & Rates Dashboard workflow for this kind of monitoring. According to the marketplace listing, it tracks four things: economic indicators, yield curve shapes, real rate decomposition and financial conditions. The listing gives its coverage as "any major economy", which is what allows Inês to change her subject from week to week. The dashboard shares the FX & Macro group with the FX Carry Trade workflow. It draws on LSEG market data and analytics, and the plugin is designed for users such as strategists who have active LSEG data entitlements.